The `/claim-chart` skill in Anthropic's claude-for-legal repository sets three requirements for a §103 obviousness mapping on a patent invalidity chart: a primary reference, one or more secondary references, and a documented motivation under *KSR* (*KSR Int'l Co. v. Teleflex Inc.*, 550 U.S. 398 (2007)). Claude is also told to flag four things: explicit teaching/suggestion/motivation, market or design-need motivation, reasonable expectation of success, and secondary considerations such as commercial success or copying.